**Am I right that rejoining a Zoom Contact Center video session on iOS starts from a URL that opens the app?**

Yes. The rejoin pattern in the Zoom plugin's Contact Center iOS examples, in Anthropic's knowledge-work-plugins repository, implements the `application(_ app: UIApplication, open url: URL, options:) -> Bool` method and forwards the opened URL to the root view controller:

```swift
func application(_ app: UIApplication, open url: URL, options: [UIApplication.OpenURLOptionsKey: Any] = [:]) -> Bool {
    return rootVC.handleRejoinVideoOpenURL(url)
}
```

`rootVC` is the root view controller, and its `handleRejoinVideoOpenURL(url)` handles rejoining the video session. Whatever `Bool` that call produces is what the method returns, so the method does no other work on the URL itself.